During a lunch break, a florist named Yuki opens Claude, planning to design a stand for her display vases. She has heard that Claude has a tool for modeling objects, but she can't tell where to begin.

The tool is Claude 3D Builds, which Anthropic released in beta on Dec 21, 2026, and it has two entry points. The first is the conversation itself: Yuki can ask Claude in a chat to use 3D Builds. The second goes through the sidebar:

1. Open Your library or Artifacts in the sidebar.
2. Select +.
3. Choose 3D Builds.

Both routes start the feature. From there Yuki can begin her vase stand with a description, photo, sketch, or CAD (computer-aided design) file.